A ticket resale app lets staff approve seat transfers proposed by a Claude agent. One transfer went through after the conversation had been interrupted, even though the approval request had returned HTTP 200.

In Claude Managed Agents, that status does not prove the call is still open. A `user.tool_confirmation` for a closed call still returns 200, but it gets no echo on the event stream. A client that real users depend on should therefore run an approved custom tool, a tool executed by your application, only once the server echoes its `allow` confirmation on the stream. It then sends the `user.custom_tool_result`.

The echo can wait for earlier calls in the same turn. If the agent asked for a price lookup before the transfer, the app should answer the lookup without waiting for the transfer's echo, since that echo may depend on it.